An operations manager at a garden-supply wholesaler is moving the company's mailing list from an old tool into Brevo. Her spreadsheet records which customers accepted email, which asked to be blocked, and columns such as region that must land in the right fields.

For a move like this, Brevo Skills – Automations.app offers `brevo-contacts-and-consent`. The plugin is listed in the Claude marketplace and holds 12 Brevo skills. Its listing assigns this one three tasks: preparing a Brevo contact import or migration, preserving channel consent and blocklists, and validating attribute mappings. Each matches part of her spreadsheet. Channel consent is the record of what customers accepted, the blocklist covers those who asked to be blocked, and an attribute mapping pairs a column such as region with a contact field. She selects "Add to Claude" on the plugin's page to get the skill.